**The platform where Fable and Mythos stop at 5.1**

Version numbers top out lower on one platform that supports the browser and computer use SDK toolsets for Python and TypeScript. There, Claude Fable and Claude Mythos come in 5.1 and 5 but not 5.2. Claude Opus comes in 5.5, 5 and 4.8 but not 5.6, Claude Sonnet in 5.5 and 5 but not 5.6, and Claude Haiku in 5.5. A developer porting a desktop agent there must choose among those versions, in beta through the Messages API. The platform is Amazon Bedrock.